**Runbook: the nightly contract-clause extraction batch**

This job extracts clauses from each day's new contracts using the Message Batches API, which processes Claude requests asynchronously. Every request opens with the same long block of extraction instructions. That identical opening is the shared prefix, and prompt caching lets later requests read it from the cache instead of processing it again. In the Messages API, caching is opt-in: it happens only where `cache_control` is set, either at the top level of a request or on content blocks.

**Stage 1, gather.** Collect the night's requests and confirm that they all begin with the same prefix.

**Stage 2, seed.** Submit a batch holding exactly one request. It carries the shared prefix and a 1-hour cache block, and its purpose is to write the prefix to the 1-hour cache.

**Stage 3, watch.** Monitor the seed job. You have to check on it to learn when it completes.

**Stage 4, release.** Submit the remaining requests as soon as the seed job is complete.

This sequence is the most cost-effective way to use the 1-hour cache with batches.

**Why the job does not use the 5-minute cache.** Batch requests commonly need between 5 minutes and 1 hour to complete. The 1-hour lifetime fits that range, so it is typically the better choice here.

**If some requests miss the cache.** Check `cache_read_input_tokens` in the usage fields to see how much was read from the cache, but do not treat a few misses as an incident. Batch requests can be processed concurrently and in any order, so the platform provides cache hits on a best-effort basis. Seeding the 1-hour cache can improve the hit rate without guaranteeing a hit for every request.